Priya runs a design studio whose team has built up a pile of inside-joke reaction icons in Zoom Team Chat. She wants a small script that shows what the studio has, adds the new logo icon and removes an outdated one.

The Zoom plugin for Claude, in the anthropics/knowledge-work-plugins repository, includes an endpoint inventory called `team-chat.md`. Its Chat Emoji tag holds exactly three operations, all under the base URL `https://api.zoom.us/v2`:

```
GET    /chat/emoji            listCustomEmojis
POST   /chat/emoji/files      addACustomEmoji
DELETE /chat/emoji/{fileId}   DeleteCustomEmoji
```

The GET call lists custom emojis, the POST call adds one, and the DELETE call removes one by its `fileId`. Adding goes to `/chat/emoji/files`, a different path from the list. The operation ID for deletion begins with a capital D. Scopes are defined per operation, so Priya checks the Zoom API Hub page for each call before building.